While rehearsing a demo, the administrator of a museum audio-guide project fed its content agent some strange inputs, and one session came back flagged as high risk on self-hosted Claude Managed Agents. He wants it off his own screen but assumes colleagues will still see it.

**Dismiss session** in risk detection does not work per person. It clears the flag for everyone in the workspace, and the flag returns only if a later review flags the session again. Once dismissed, the session is left out of emails and no longer counts toward automatic pause, the option that stops an agent after risky sessions.

There is no way to reverse a dismissal. If a teammate still needs to study the flagged session, he should wait until they have finished. Only the `admin` role can dismiss a session.